Giving a research agent access to online material in Claude Managed Agents (beta) takes two named tools, one that searches and one that fetches. Each is written as `{"name": ..., "enabled": True}`, with the names `web_search` and `web_fetch`. The toolset's default permission policy is set separately, through `"default_config": {"permission_policy": {"type": "auto"}}`. Both settings are part of the `agent_toolset_20260401` entry in the agent's `tools`, and the named tools go in its `configs` list. Python:

```python
toolset = {
    "type": "agent_toolset_20260401",
    "default_config": {"permission_policy": {"type": "auto"}},
    "configs": [{"name": n, "enabled": True} for n in ("web_fetch", "web_search")],
}
```